**Q: Our telemetry destination uses an `include` workspace list. One team's workspace no longer needs to export there. If I remove it from the list, does its data really stop flowing?**

Yes. When the destination's list is an `include` list, taking a workspace off it means that workspace's spans stop going to the destination. The removal is done with the Claude API's beta endpoint `DELETE /v1/organizations/telemetry_destinations/{destination_id}/workspaces/{workspace_id}`, passing the destination's `tdst_...` ID and the workspace's `wrkspc_...` ID.

This outcome is specific to `include`. The same request against a destination with an `exclude` list has the opposite effect and starts sending the workspace's spans, so confirm the list type first.